**Side by side: `EnvironmentWorker` and the session tool runner**

Two SDK helpers can execute tool calls for a self-hosted environment in Claude Managed Agents (beta, header `managed-agents-2026-04-01`). They differ in how much setup falls to you.

| | `EnvironmentWorker` | Session tool runner |
| --- | --- | --- |
| Scope | Polling, setup and tool runs | Tool calls for one session that is already claimed |
| `AgentToolContext` (working directory and path policy) | Managed for you | You create it |
| `tools` | Optional factory; defaults to the standard toolset | A list that you build (Go: `Tools`) |
| `max_concurrent_calls` | Accepted | Accepted |

The runner is `client.beta.sessions.events.tool_runner()` in Python, `client.beta.sessions.events.toolRunner()` in TypeScript and `client.Beta.Sessions.Events.NewToolRunner()` in Go. Its tool list is prepared like this in Python, where `client` is your client and `work` is the claimed item:

```python
from anthropic.lib.tools.agent_toolset import (
    AgentToolContext,
    beta_agent_toolset_20260401,
)

async with AgentToolContext(
    workdir="/workspace", client=client, session_id=work.data.id
) as env:
    tools = beta_agent_toolset_20260401(env)
```

With this `workdir`, skills are downloaded to `/workspace/skills/<name>/`. The list holds the standard `bash`, `read`, `write`, `edit`, `glob` and `grep`. TypeScript gets the same list from `betaAgentToolset20260401(ctx)` and Go from `agenttoolset.BetaAgentToolset20260401(env)`.

One convenience of `EnvironmentWorker` concerns memory stores. It adds the session's store directories to `allowed_roots` (TypeScript: `allowedRoots`; Go: `AllowedRoots`), the extra directories that the file tools can reach, so you don't list them.

Concurrency works through the same option in both helpers. `max_concurrent_calls` (TypeScript: `maxConcurrentCalls`; Go: `MaxConcurrentCalls`) caps how many of a session's tool calls run at once and defaults to 1. Above that value, calls from different session threads run concurrently, so the tools must be safe to call concurrently.